**After switching models I got `input_transformations` back as an empty list. Good sign, or did something get wiped?**

It's a good sign. After a mid-conversation model switch, `[]` means that the earlier thinking blocks were kept and the new model uses that reasoning. You get this result when blocks from Claude Opus 5 or Claude Fable 5 are replayed to Claude Fable 5.1.

Two more switches were observed returning `[]` on the Claude API: Claude Sonnet 5.5 to Claude Opus 5.5 on 2026-10-14, and Claude Opus 5.5 to Claude Fable 5.2 on 2026-11-25. The contrasting case is a model that can't read the blocks: with the preserved-thinking beta header on, each dropped block is reported as `thinking_dropped` with the reason `model_binding_mismatch`.